**Q: Somebody mentioned a "Bundle" for Claude in our Slack. What's that, and can I inspect ours through an API without changing anything?**

They mean a Claude Tag Bundle. Claude Tag is Claude working as a teammate in Slack, and a Bundle is a named set of access, such as connectors and repositories, that Claude can use in a Slack channel or workspace.

For a look without edits, use the Claude Tag API with an Enterprise Admin API key that holds `read:claude_tag`. That scope reads Bundles and Claude Tag's Slack settings. Changing a Bundle or attaching one takes the separate `write:claude_tag` scope, which you can leave off the key.